`reference/catalog_refresh.md` is the catalog refresh reference of the `seo-ai-visibility` skill, one of the skills in Anthropic's Small Business plugin in the anthropics/knowledge-work-plugins GitHub repository. The file describes a bulk product pass for online stores, summed up in its own words as "Score every product, rewrite the worst, apply in approved batches." Scoring measures how well each product is described, rewriting targets the weak listings, and the changes go in only batch by batch with the owner's approval.